One Jira ticket per data source is the output when BigID Security Posture risk cases tied to a particular policy are converted into tickets through Claude. Requests to "ticket," "file," or "track" BigID findings are the intended triggers for this work. In the BigID plugin on the Claude marketplace, the skill responsible is `bigid-create-jira-tickets-for-policy-violations`.